Everything works at first for the analysts at a consulting firm, but roughly an hour after they sign in, Claude Desktop's background token renewal fails and Microsoft Entra reports `AADSTS90009`. The support technician's workaround so far has been telling people to log in again.

The token belongs to the bootstrap sign-in, which authenticates users to the firm's bootstrap server, the HTTPS endpoint that returns their configuration. When silent refresh breaks after about 1 hour with this code, the likely cause is how `scopes` is written inside `bootstrapOidc`. The failing form is:

```
api://CLIENT_ID/.default
```

The form to use is the bare GUID:

```
CLIENT_ID/.default
```

`bootstrapOidc` can be set only in the MDM profile or the local configuration file, so the change is made there and not in the server's response.